# Why did my dot-product and cosine scores stop agreeing after I cut Voyage AI vectors?

**Question.** I stored `voyage-code-4` embeddings at the default 1024 dimensions for a Claude coding tool. To save space I kept only the first 256 columns in Python. My dot-product scores used to match cosine similarity, and now they differ. What did I miss?

**Answer.** The slice was right, but the second step is missing: normalizing again.

Voyage AI returns embeddings normalized to length 1. That property is the reason cosine similarity is equivalent to the faster dot product, and the reason cosine similarity and Euclidean distance rank results identically. All three measures are usable. Once dimensions are removed, rescale each row so that it is a unit vector again:

```python
import numpy as np
import voyageai


def embd_normalize(v: np.ndarray) -> np.ndarray:
    row_norms = np.linalg.norm(v, axis=1, keepdims=True)
    if np.any(row_norms == 0):
        raise ValueError("Cannot normalize rows with a norm of zero.")
    return v / row_norms


vo = voyageai.Client()
embd = vo.embed(["Sample text 1", "Sample text 2"], model="voyage-code-4").embeddings

resized_embd = embd_normalize(np.array(embd)[:, :256]).tolist()
```

Each row is divided by its Euclidean norm. The `ValueError` guards against division by zero when a row's norm is zero.

Keeping the leading dimensions is the correct choice because `voyage-code-4` generates Matryoshka embeddings, which hold coarse-to-fine representations in a single vector. This applies to Voyage AI models that support multiple output dimensions.

For text that has not been embedded yet, there is a shorter route: pass `output_dimension` (for example, `output_dimension=256`) and the API returns the smaller vectors. Truncating and renormalizing is the method for vectors that are already stored.